**Q: C# dev here. Besides the store ID, is anything configurable when a Claude Managed Agents session gets a memory store?**

Two optional fields are available on the memory store resource, which is in beta. In C# and Go they're `Access` and `Instructions`; elsewhere they're `access` and `instructions`.

`Access` decides whether the agent can modify the store. It accepts `read_write` or `read_only`, and omitting it gives you `read_write`. Choose `read_only` for any store the agent has no reason to change, because a writable store can be poisoned by prompt injection.

`Instructions` holds guidance for this particular session on how to use the store, such as "Check before starting any task." The limit is 4,096 characters, and the agent sees the text next to the store's `Name` and `Description`.